Status `400` is what Amazon Bedrock returns for a Claude request whose end-customer attribution value is malformed. This rejection applies to the requests that can carry the value, which travels in the request body on this platform. The value is called a user profile ID. Getting past the rejection doesn't show that it corresponds to a profile of yours, so send only IDs of user profiles you created, from AWS accounts you linked.